Multi-step probability problems occasionally trip up a statistics homework solver built on Claude Managed Agents (beta). The agent already has the course notes and an instruction to check its work. Its developer is looking for a way to get more careful answers without solving each problem twice.

The setting is effort, and it lives on the agent's model field, which takes an object holding the model ID and the effort level:

```
model: {"id": ..., "effort": ...}
```

Raising effort above the model's default is a recommended way to improve accuracy for an agent that answers or solves one item at a time, in place of checker agents or second passes, which multiply the cost of every answer. One limit applies: on Claude Fable 5.2 and Claude Mythos 5.2, go above `high` only where a gain is measured. On those models the developer compares results on sample problems first.